Claude Tag can obtain an access token from a Google Cloud service-account key and add it to the requests that a session sends. To act as a particular Google Workspace user, the credential's `subject` is set to that user's email address; with null, it acts as the service account itself. The OAuth scopes go in `scope` as a string with spaces between them. A Bundle credential that works this way has `auth.type` set to `"gcp_service_account_key"`, and it is changed through the Claude API's beta Update Bundle Credential endpoint.